Pull request review at Anthropic is handled first by multiple agents, which automatically review a PR when it is opened. Each agent is designed and scoped to a specific, narrow focus and uses RAG (retrieval-augmented generation) for extra context and memory of past incidents. Deputy CISO Jason Clinton argues that this is much more effective than one mega-prompt or super security agent for three reasons: the agents do not share biases and blind spots, one that is compromised or makes a mistake can be caught by other reviewers, and effort is not spread too thinly across focus areas.